**Setting the effort level to `'max'` in TypeScript**

The effort level `'max'` worked at runtime in the Claude Agent SDK for TypeScript before the type definitions allowed for it. Release 0.3.214 closed that gap by adding the value to the declared type, so typed code can pass it directly. The parameter in question is `effortLevel`, and the function that takes it is `applyFlagSettings`:

```ts
const effortLevel = 'max';
applyFlagSettings({ effortLevel });
```